Company spend, bills, cards and accounting are the four areas handled by the finance platform called Light. The description comes from Light's own entry in the Claude marketplace, which calls it "the finance platform for your company's spend, bills, cards, and accounting." That same entry offers a connector through which Claude can work with a user's Light data.